**Using the `safeguards` field to pick a logged request**

`safeguards` is the request field that Claude Code sends for auto mode's server-side checks, and it identifies which log entry to study when an LLM gateway is suspected of removing or changing a header value or field. Open the gateway's logs from the session that was tested and find the first request that arrived with `safeguards`. The first one matters because a session can stop sending the field after a failure. Then compare that request, and its response, on both sides of the gateway.